**`networking` on a self-hosted environment variable credential**

`networking` (`Networking` in C# and Go) is the field of an environment variable credential that carries its list of hosts, `allowed_hosts`. That list is spelled `allowedHosts` in Java and PHP, and `AllowedHosts` in C# and Go. Such a credential keeps a placeholder in the sandbox, and the egress gateway inserts the real secret for the listed hosts. A self-hosted Claude Managed Agents server requires the type `limited`, and it requires each listed host to appear in the server's `egress.allowed_hostnames` setting. Otherwise it returns a `400` error naming the field.